Working out what type a document is, separating a bundle into its individual documents, and filling in a PDF form are three distinct jobs. In the Claude marketplace, a single plugin's listing claims all of them, alongside pulling fields, tables and line items out of files. Extend is the plugin in question, and its tagline reads "Turn documents into structured data."